While cleaning up an older Model Context Protocol (MCP) server, Piotr finds that every time it asks the client for an LLM completion, it also asks for context from all connected servers to be attached. He wonders whether to keep that line.

The line sets `includeContext` on the `sampling/createMessage` request:

```json
"includeContext": "allServers"
```

Both `"allServers"` and `"thisServer"` are deprecated as of protocol version 2025-11-25 (SEP-2596). They will be removed no later than the Sampling feature itself, which is deprecated as of 2026-07-28 under SEP-2577. Servers SHOULD leave the field out or use `"none"`, the default:

```json
"includeContext": "none"
```

There is one exception. A server SHOULD use the deprecated values only if the client declares `ClientCapabilities.sampling.context`. Piotr can either drop the field or check for that capability before sending either value.